Arriving too early, too late or at a full meeting produces a distinct error code in the Zoom Meeting SDK for Windows. By the Zoom plugin's troubleshooting guide, a meeting not yet begun gives 7, `MEETING_FAIL_MEETING_NOT_START`, resolved by waiting for the host. One already finished gives 6, `MEETING_FAIL_MEETING_OVER`, and a different meeting must be joined. Reaching capacity gives 9, `MEETING_FAIL_MEETING_USER_FULL`, where waiting for a slot or using livestream are the choices. An incompatible SDK version, fixed by updating the SDK, gives 10, `MEETING_FAIL_CLIENT_INCOMPATIBLE`.